Marcus manages a small web team. After adding the team's repository to Claude, he asked who had changed the checkout page last week and which bug reports were still open. Neither answer was in the material Claude had.

The cause is the scope of Claude's GitHub integration, the built-in feature that lets Claude read a repository added to a chat or a project. It leaves out four things: commit history, pull requests, issues, and repository metadata. Last week's authorship is recorded in commit history, and the bug reports are issues, so Claude sees neither.

The integration does bring in file names, file contents, and branch content. Marcus can ask Claude to explain how the checkout code works now. If his goal grows into having Claude edit code, run commands, and open pull requests in the repository, the product for that work is Claude Code.